A project manager rolling out Claude Enterprise at a manufacturer finds that two colleagues each believe a setup task was handed to them. He wants to know which handoff still counts.

The Claude Compliance API feed, `GET /v1/compliance/activities`, records these handoffs. `admin_setup_checklist_step_delegated` means a step of the Claude Enterprise admin setup checklist was delegated to a teammate, who can be an organization member or an email address that has not joined the organization yet. A new delegation replaces any earlier delegation of that step, so only the most recent one for the step applies. `admin_setup_checklist_step_delegation_cancelled` means the delegation of a step was cancelled. Requesting both names through the `activity_types[]` filter gives him the history of handoffs and cancellations.